A career counselor at a community college is thinking of recommending a job-search add-on to students who use Claude, and she first wants to know exactly what it contains. For the Snagajob plugin, the Claude marketplace listing names two tools, meaning the functions that the plugin makes available in a conversation:

```
get_job_details
search_jobs
```

The names line up with what the listing says the plugin does. It lets users search for hourly and part-time jobs by title, location or industry, and it lets them view job details, pay and shift information. Neither `search_jobs` nor `get_job_details` is named for submitting an application, and the listing sends users to Snagajob to apply. She can tell students to search and read in the chat, then apply on Snagajob.